**Writing a rotation checklist for our MCP tunnel (Anthropic Helm chart, Workload Identity Federation). I have "run helm upgrade" and "revoke the old API token". What am I missing?**

One item needs expanding and the other can go. The setup component, which fetches the tunnel token, re-runs on `helm upgrade` only when forced. Rotation with programmatic access therefore needs an incremented `tunnel.tokenVersion` in `values.yaml` together with `--set setup.force=true`:

```bash
helm upgrade mcp-tunnel \
  oci://us-docker.pkg.dev/anthropic-public-registry/charts/mcp-tunnel \
  --version 2.1.0 \
  -n mcp-tunnel \
  -f values.yaml \
  --set setup.force=true
```

Delete the revocation item. The setup component authenticates with Workload Identity Federation, so there is no API token to revoke. MCP tunnels on Claude Platform are in research preview.